**What does "Commercial organization" mean for Claude Code and zero retention, and is there any catch once we qualify?**

A Commercial organization is one under Anthropic's Commercial Terms of Service, as distinct from a consumer Claude account. A legacy zero data retention (Legacy ZDR) arrangement applies to Claude Code when it is used with API keys from such an organization. The catch is metrics logging. If it is enabled in Claude Code, productivity data such as usage statistics is exempted from Legacy ZDR and may be retained. Claude Code on Claude Enterprise is a different case altogether: Legacy ZDR doesn't cover it, and it has a separate ZDR offering of its own.